`anthropic.CacheControlEphemeralTTLTTL1h` is the Anthropic Go SDK constant that selects a 1-hour TTL (time to live) for Claude API prompt caching, replacing the 5-minute default. It goes in the `TTL` field of an `anthropic.CacheControlEphemeralParam` struct, and that struct becomes the value of `CacheControl`. The constant's name contains `TTL` twice in a row.

```go
CacheControl: anthropic.CacheControlEphemeralParam{TTL: anthropic.CacheControlEphemeralTTLTTL1h},
```